A language-tutoring product uses a multi-turn agent on the Claude API. The team shortened the tutor's replies to cut waiting time and replayed a fixed script of student messages as a test. Each reply finished sooner. In live sessions, however, students began asking "What do you mean?" more often.

In a multi-turn agent, shorter replies change what the user sees, and that can change what happens next. A scripted test cannot show this, because its student messages stay the same whatever the tutor says.

The effect should be measured on an eval, a scored set of test conversations, whose user turns respond to the agent's replies. The team builds one in which each student turn reacts to what Claude just wrote, asking for clarification when a reply is too terse. Running both versions of the tutor through it reveals whether brevity saves time across the conversation or triggers extra turns.